**Our team runs internal experiments with Claude. A linked customer has plenty of room under their cap, so is charging those runs to them allowed?**

No. Linked billing, which is in beta under Claude Platform OAuth, lets you bill a customer only for the Claude usage that they and their users cause in your product. Your own experiments aren't caused by them, so they don't belong on that customer's bill.

Set `bill_to` to `"user_profile"` in `billing_policy` only on requests that meet that rule. Also state the rule inside your product before real customers link, so that they know what you bill them for when they approve your app.